The `"server_timeout"` value of `stop_reason` arrives in a 200 response when a Claude API request with Resumable Messages (beta) enabled reaches the server timeout, the time the API works on one request. It can show up earlier than the timeout value. A response that includes a resumption token is resumed in the same way as a `max_tokens` stop. Only two situations produce a `timeout_error` response instead: the request has no new output, or the API can't stop it cleanly.